"Sign in with Claude Console" changed in Claude Desktop v3.1623.0 (2026-10-20) for third-party (3P) deployments. The option now keeps the user's sign-in, where earlier versions created an API key in the organization. A key that an earlier version created does not stop being used at update time: the app continues with it until the user next signs in.